Users of a terminal chat tool written in Rust complain that the screen stays blank until Claude's whole answer appears at once. The hobbyist who maintains it wonders whether he needs a different endpoint to show text as it arrives.

He doesn't. In the Anthropic Rust SDK (`anthropic-sdk-rust`), two methods on `client.messages()` call the same endpoint, `POST /v1/messages`, and accept the same params type, `MessageCreateParams`. They differ in what awaiting them returns. `create` gives back one complete `Message`, which is what his tool uses now. `create_stream` gives back an `EventStream<MessageStreamEvent>`, a stream of events for streaming the response.

```rust
// params is a MessageCreateParams in either call
client.messages().create(params).await        // Message
client.messages().create_stream(params).await // EventStream<MessageStreamEvent>
```

The code that builds his params can stay; he switches the method and handles events instead of a finished message.